An engineering manager is asked by her director why the Model Context Protocol (MCP) project uses formal roles at all, when maintainers could simply promote whoever seems capable. She needs the project's own reasoning for a briefing.

SEP-2148, "MCP Contributor Ladder", created on 2026-01-15, gave five needs. Contributor development calls for a visible path from first contribution to project leadership. Trust building means that merge rights and other high-privilege responsibilities are earned through commitment and good judgment over time. Organizational diversity matters because multiple organizations contribute. Scalability is needed because Core Maintainer bandwidth is limited. Recognition through defined roles acknowledges effort and encourages sustained engagement.

The SEP also answered the director's alternative directly: without a ladder, advancement decisions become ad-hoc, potentially inconsistent and opaque to the community. SEP-2148 is Final, so it preserves the reasoning as accepted and omits later changes.